# Handoff note: automating an S3 bucket connection with the Admin API

You are taking over the Enterprise Frontier Safeguards (EFS) storage work for our Claude Platform workspace. EFS is in beta. We use its customer-owned storage, so the workspace's data goes to a bucket in our own cloud account in place of Anthropic-managed storage. Amazon S3 and Google Cloud Storage are the bucket types, and ours is S3.

**What exists in our account.** An S3 setup needs three things that we create ourselves: the bucket, an encryption key for it, and roles. Anthropic reaches the bucket through those roles.

**What the Admin API covers.** It can register the bucket, activate it, and attach it. It doesn't replace the Claude Console entirely, because the setup file is still obtained there. Plan for that Console step in any pipeline. The alternative to the API is to connect the bucket, key, and roles in the Claude Console.

**How to see Anthropic's activity.** Every time Anthropic assumes one of our roles, our account's logs record it. Look in AWS CloudTrail for those calls.

**What to keep out of cleanup scripts.** Don't let a job delete the roles casually. The bucket holds Sealed Safety Data (prompts, responses, and model reasoning, encrypted in Anthropic's format), and without Anthropic's access the workspace's requests may be refused until access returns. If we decide to end the arrangement, run the "Stop using your bucket" steps in their given order.